An organization that wants to serve Claude Code plugins from its own self-managed GitHub instance should expect the credentials required to vary from one surface to the next. With that difference in mind, the setup is supported: it is the plugin marketplace part of Claude Code's GitHub Enterprise Server support, which Team and Enterprise plans include.